**Q: I assumed Claude Code keeps its own copy of any plugin it installs, so after installing ours (a `command` source with `"mode": "link"`) I can clean up the generated folder. Right?**

Not in link mode. A link-mode `command` plugin has no copy: its cache entry contains links to the directory your command printed, and Claude Code loads the plugin through those links every time it starts. The printed directory has to remain where it is for as long as the plugin is installed. If you want to delete the folder after the command exits, use `"mode": "copy"` instead.

Your starting location matters too. A Claude Code session launched in the printed directory, or in any directory beneath it, doesn't load the link-mode plugin, so start sessions elsewhere.